**Claude Opus on Google-managed Claude: all nine IDs**

Claude Opus has nine Agent Platform API model IDs on Claude Models on Google Cloud (Google managed).

| Model | ID |
| --- | --- |
| Opus 5.6 | `claude-opus-5-6` |
| Opus 5.5 | `claude-opus-5-5` |
| Opus 5 | `claude-opus-5` |
| Opus 4.8 | `claude-opus-4-8` |
| Opus 4.7 | `claude-opus-4-7` |
| Opus 4.6 | `claude-opus-4-6` |
| Opus 4.5 (deprecated) | `claude-opus-4-5@20251101` |
| Opus 4.1 (deprecated) | `claude-opus-4-1@20250805` |
| Opus 4 (deprecated) | `claude-opus-4@20250514` |

The three deprecated models are the ones with dated IDs.